# Sampling in the Model Context Protocol: a server borrows the client's LLM

The Model Context Protocol (MCP) specification, version 2026-07-28, defines a request that travels from server to client: `sampling/createMessage`, whose type is `CreateMessageRequest`. With it, an MCP server asks the client to sample an LLM, meaning to have a model generate a message, on the server's behalf. The request has two parts: `method`, fixed to the string `"sampling/createMessage"`, and a required `params` object of type `CreateMessageRequestParams`.

A basic request looks like this:

```json
{
  "method": "sampling/createMessage",
  "params": {
    "messages": [
      {
        "role": "user",
        "content": { "type": "text", "text": "What is the capital of France?" }
      }
    ],
    "modelPreferences": {
      "hints": [{ "name": "claude-3-sonnet" }],
      "intelligencePriority": 0.8,
      "speedPriority": 0.5
    },
    "systemPrompt": "You are a helpful assistant.",
    "maxTokens": 100
  }
}
```

The hint naming `claude-3-sonnet` does not decide which model runs. Model selection is entirely at the client's discretion. The optional `modelPreferences` object states what the server would like, and the client MAY ignore it.

The user also has a place in the exchange. Before sampling starts, the client should tell the user about the request, so that the person can inspect it and decide whether to approve it. This arrangement is called human in the loop.

Sampling is a deprecated feature. As of protocol version 2026-07-28, SEP-2577 deprecates `sampling/createMessage`, including both `CreateMessageRequest` and `CreateMessageRequestParams`. The feature remains in the specification for at least twelve months.